For a threat-modeling session, an online ticketing company's developer adds a hard scenario: the delivery network in front of Anthropic is taken over by an attacker. Her draft marks the connection to the internal seating tools as safe, since requests are encrypted all the way to the company's proxy.

That entry needs correcting for an MCP tunnel in Claude Enterprise. The TLS session keeps a content delivery network (CDN) that only forwards or logs traffic from reading requests on the hop from Anthropic to the proxy. A compromised CDN can do more. It can steal both the connect token and the setup token in transit, or steal an Owner's claude.ai session, which alone is enough to create both tokens.

With those credentials, the CDN can add its own certificate authority (CA) and receive the company's requests, and the TLS session doesn't prevent it. She records this as a remaining impersonation threat.